**Exit conditions for an async tool loop?**

*Porting Anthropic's Python example for async tools on the Claude Messages API. I need the list of responses that end the loop.*

Three responses can end it:

- **Claude ends its turn while a call is running, and nothing finishes in time.** The loop waits up to 30 minutes for a running call to finish. If one does, it sends the late results and continues. If none does, it ends.
- **Claude ends its turn with no call running.** The loop ends.
- **The response stops for another reason, such as `max_tokens`.** The loop ends and leaves that response out of `messages`.

A failed request or an error during a wait also stops it. The 30 minutes is the example's own limit, because the API measures no timeout. Set yours longer than your slowest tool takes.